If you already know the availability of MCP tunnels in Claude Enterprise, you also know it for installs where you create the certificate authority (CA) yourself and an Owner or Primary Owner adds it in claude.ai. The two are the same. That kind of install, which can also include a server certificate you issue for the tunnel stack's proxy, goes by the name your own certificates.